# Troubleshooting: the Claude Code session type doesn't match the task

Claude Code offers cloud sessions, which run on cloud infrastructure with code from your GitHub repositories, and local sessions, which run in Claude Desktop, your terminal, or your IDE. Each symptom below points to the other kind of session.

## "I'd have to commit half-finished code before handing this to the cloud."

You are actively developing and have uncommitted work in your local repository. Use Claude Code locally. A local session keeps everything in one place, so you can iterate on the changes quickly with no need to commit or push work that isn't ready yet.

## "I keep rewriting my cloud prompt because I don't know what I want."

The requirements are still unclear. Figuring out how to solve a problem, or comparing different approaches, is exploratory work, and a local session handles it better than a cloud session. The conversation goes back and forth, you refine the request as you learn, and requirements that were hidden at the start become clear.

## "I want to see results sooner and catch mistakes early."

Switch to a local session, which provides lower latency than a cloud session. You can watch Claude work in real time, and if something goes wrong early in the process you can stop it or send it in another direction. This is the better fit whenever you want to iterate rapidly.

## "I only need one change in a repository I've never cloned."

Here the local route is the mismatch. Start a cloud session instead. For a repository that you haven't cloned or would rather not set up on your machine, the cloud session takes care of the environment setup.